Before writing any application code, a freelance consultant wants to check from her terminal that she can hand a client's receipt to an agent session. She has an API key, a session ID and the ID of a file she uploaded earlier.

One curl command to the Claude API does it. Add Session Resource, a beta Managed Agents endpoint, takes a POST at `/v1/sessions/{session_id}/resources` on `api.anthropic.com`:

```bash
curl https://api.anthropic.com/v1/sessions/$SESSION_ID/resources \
    -H 'Content-Type: application/json' \
    -H 'anthropic-version: 2026-10-21' \
    -H 'anthropic-beta: managed-agents-2026-04-01' \
    -H "Authorization: Bearer $ANTHROPIC_API_KEY" \
    -d '{
          "file_id": "file_011CNha8iCJcU1wXNR6q4V8w",
          "type": "file",
          "mount_path": "/uploads/receipt.pdf"
        }'
```

She sets `SESSION_ID` and `ANTHROPIC_API_KEY` in her shell and swaps in her own `file_id`. The key travels as a bearer token in the `Authorization` header, and the optional `mount_path` is the file's path in the container.